**Building user or assistant turns from one Python function**

Converting stored chat rows into Claude API messages often means passing the role through as a variable, as in `{"role": role, "content": text}`. With the Anthropic Python SDK v2, a type checker objects when `role` can be either `"user"` or `"assistant"`, though only type checking is affected. Construct the dict for one role at a time so each result matches a member of the `MessageParam` union:

```python
if role == "user":
    return {"role": "user", "content": text}
return {"role": "assistant", "content": text}
```